A solar installer's quoting tool reads roof measurements and utility bills, then proposes a system. Its developer has 200 past quotes to test against but no idea whether to begin at the cheapest setting or the strongest.

With Claude Fable 5.2, begin in between. Set effort, the level that governs thinking, tool calls, turn time, and token use, to `high`. It is the default on the Claude API and delivers most of the capability gain. Score the 200 quotes there as a baseline. Then run them at `medium`, and step down wherever the evals hold, because `high` uses more tokens and more time. Treat `xhigh` and `max` as experiments: above `high`, gains on Claude Fable 5.2 are uneven and task-dependent, so only the installer's own results can show whether moving up is worth it.